**A bound letter won't type at the Claude Code prompt**

*Okay, this one had me laughing. I bound a plain letter under the `Chat` context, and now I can't type that letter in my messages to Claude Code. Yet it types fine in dialogs. Why the difference?*

The main prompt gives bindings priority. Claude Code checks each key you press there against the active contexts (the areas of the app where a block of bindings applies, `Chat` being the main input area), and the character is typed only if no binding claims it. Your binding is claiming that letter.

Text fields inside dialogs and panels work the other way: an unmodified printable key goes to the field without being matched. To get the letter back at the prompt, move that binding in `~/.claude/keybindings.json` to a combination with a modifier.